The 5-minute write price is the figure to use when estimating what a credit token takes off the bill for a retried Claude request, because the cache is valued at that price. The token comes with a refusal and is redeemed when the request is resent to another model, so that the conversation is not paid for twice in caching. This valuation rule belongs to fallback credit, which Claude Platform offers in beta.